A release manager already scans every library that ships in his company's products, and he asks whether the same scan covers the new AI agents. Anthropic's guide "Zero Trust for AI Agents" explains why it falls short. Unlike static software supply chains, agentic ecosystems often compose capabilities at runtime, loading external tools and agent personas dynamically. According to the guide, this expands the attack surface beyond what traditional software composition analysis, the kind of component scanning he relies on, can handle. The guide adds a second concern under supply chain and dependency risks: it says frontier models are very effective at recognizing the signatures of known, already-patched vulnerabilities in unpatched upstream components.